**Can any organization with an API key call the user activity analytics endpoint?**

*I assumed that once you have an API key, all of the organization endpoints are open to you. Is that true for `/v1/organizations/analytics/users`?*

No, there are two requirements. The Claude API's List User Activity endpoint, `GET /v1/organizations/analytics/users`, is available only to organizations on a Claude Enterprise plan. On top of that, the API key making the request must have the `read:analytics` scope. Before you build a report on per-user activity, confirm both: that your organization's plan is Claude Enterprise, and that the specific key your script uses carries `read:analytics`. Holding a key without that scope does not meet the requirement, even on an Enterprise plan.